A marketplace for used guitars asks Claude to read each seller's description, assign a condition grade and decide whether the listing needs more photos. A regular expression hunts through the reply for "mint", "good" or "fair", and it misfires on a sentence such as "good neck, fair overall".

Writing a regex to pull a decision out of free-form model output is a clear sign that the decision should be a tool call. On the Claude API, a tool schema enforces the shape of the output, which suits any case needing a JSON object with specific fields instead of prose that happens to contain the information.

The developer defines a user-defined tool whose schema has one field for the grade and one for the photo decision, then includes it in the `tools` array. When Claude calls it, the `tool_use` block carries a JSON object of arguments that replaces the parsing.